**Granting reviewers access on the right path**

A customer who grants reviewers access in their own Google Cloud Storage bucket must adjust the paths shown in general Enterprise Frontier Safeguards (EFS) instructions, which place folders directly under `<organization ID>/`. The adjustment also covers `safeguards-data/slab/` and the folder from which Anthropic reads Safety Case responses, `review-responses/`. For a customer-held Cloud Storage bucket on Claude Platform, the user profile ID is added after the organization ID:

```
<organization ID>/<user profile ID>/
```